**Q: Am I right that the meeting dashboard example in the Zoom plugin keeps everything in memory, so I shouldn't ship its storage as written?**

Yes. The meeting dashboard example in the Zoom plugin for Claude (partner-built/zoom-plugin in anthropics/knowledge-work-plugins) holds its tracked meetings in a plain JavaScript Map inside the Node.js process, and the comment on that line warns you to swap it out for production:

```javascript
// In-memory store (use Redis/database in production)
const meetings = new Map();
```

The Map is keyed by meeting ID. The REST route and the webhook receiver write to it, and the status route reads from it. For production, the example names Redis or a database as the replacement.